**Migration note: moving a service from SigV4 to an API key**

A summarization service calls `POST /v1/messages` and `POST /v1/messages/count_tokens` on Claude Platform on AWS, signing its requests with AWS SigV4. The team plans two changes in one release: authenticate with an API key (a bearer token), and start sending the `anthropic-beta` header. This note lists what each change means for IAM.

*The API key needs one new permission.* A principal may authenticate with a bearer token rather than SigV4 only when it is granted `aws-external-anthropic:CallWithBearerToken`. The permission works at the authentication layer and maps to no route, so it replaces nothing. The service keeps its route-mapped actions next to it:

| Purpose | Action |
| --- | --- |
| Authenticate with the key | `CallWithBearerToken` |
| `POST /v1/messages` | `CreateInference` |
| `POST /v1/messages/count_tokens` | `CountTokens` |

A key holder granted `CallWithBearerToken` alone would be authorized for neither route.

*The beta header needs none.* Whatever action authorizes a route also authorizes requests to it that carry `anthropic-beta`. Beta variants have no separate IAM action, so `CreateInference` already covers the beta calls to `POST /v1/messages`.

*CloudTrail class of the service's calls.* AWS CloudTrail puts each Claude Platform on AWS action in one of two classes. Management events are control-plane operations, and Data events are high-volume data-plane operations. `CreateInference` and `CountTokens` are Data events. If the service later adopts batch, model, file, skill, user profile, or usage and cost actions, those are Data events as well.